A process development scientist has a nested results file from a cell counter and a collaborator who works only in Excel. He needs a CSV file to send before their meeting.

His file is ASM JSON, a hierarchical format that spreadsheets need flattened. The flattening guide of the instrument-data-to-allotrope skill, in the bio-research plugin of the `anthropics/knowledge-work-plugins` repository, defines a Python function called `flatten_asm` and shows how to use it:

```python
with open("asm_output.json") as f:
    asm = json.load(f)

df = flatten_asm(asm, "cell-counting")
df.to_csv("flattened_output.csv", index=False)
```

There are three steps. First, `json.load` parses the file, because `flatten_asm` expects parsed JSON. Next, the call with `"cell-counting"` as the technique returns a pandas DataFrame with one row per measurement. Finally, `to_csv` writes `flattened_output.csv` with `index=False`. The script also needs `import json`, `import pandas as pd` and the function's definition above these lines.